**Q: Can I create a Claude Platform user profile and flag it as eligible in a single call? Does it differ between EFS and ZDR?**

One request can do both. Add two things to the user profile create request:

- The beta `platform-efs-attestation-2026-11-05`.
- The `policy_attestations` used to mark an eligible end customer. The Java and PHP SDKs spell it `policyAttestations`, while C# and Go use `PolicyAttestations`.

This is a beta capability, so in an SDK or the CLI you call the beta create method and pass that beta to it. Neither addition changes with the program: Enterprise Frontier Safeguards (EFS) and zero data retention (ZDR) use the identical beta and the identical attestations.